# Event deltas in Claude Managed Agents

A Claude Managed Agents session reports its activity on a session event stream. By default, the agent's reply text appears there as buffered `agent.message` events, and each one is emitted only after the model request that produced it has completed. A user watching the stream therefore sees none of a reply's text until that request finishes. Event deltas fill the gap by letting a client draw the text piece by piece, as a live preview, while the model is still generating.

The feature is in beta under the header `managed-agents-2026-04-01`. It is offered on the Claude API, Amazon Bedrock, Claude Platform on AWS, and Claude Models on Google Cloud (Anthropic managed).

Two event types carry a preview on a connection that has opted in. The first, `event_start`, announces the type and `id` of the event that is coming:

```json
{
  "type": "event_start",
  "event": {
    "type": "agent.message",
    "id": "sevt_01abc..."
  }
}
```

When the announced event is an `agent.message`, `event_delta` events follow with fragments of text:

```json
{
  "type": "event_delta",
  "event_id": "sevt_01abc...",
  "delta": {
    "type": "content_delta",
    "index": 0,
    "content": {
      "type": "text",
      "text": "Here is the summary"
    }
  }
}
```

Here `event_id` says which event the fragment extends, and `delta.index` says which content block within that event it belongs to.

Previews are delivered on a best-effort basis and exist to help with display. The authoritative record is always the buffered `agent.message`. A client that skips every `event_start` and `event_delta` still receives a stream that is complete and correct.